One server at Sofia's real estate firm powers a listings map, a mortgage calculator, and a viewing calendar. All three open in Claude with the same house symbol, and agents mix up the tabs.

Each of these is an MCP App, an interactive interface within a Claude conversation, and each can have its own icon. The shared symbol comes from the `icons` list in the server's `serverInfo`. To separate them, Sofia adds an `icons` list to the tool that opens each app, in her server's `tools/list` result. Claude uses the tool's icon before the server's, so the map, calculator, and calendar each get their own symbol. She lists her server's tools to check that the field is there.

Version 1 of the TypeScript SDK (`@modelcontextprotocol/sdk`) doesn't send tool `icons` through `registerTool` or `registerAppTool`. Declared icons also aren't available in every organization or conversation.